**Planning memo: one internal dashboard for two Anthropic organizations**

**Background.** Our developers work in a Claude Console (Claude Platform) organization, and the rest of the company uses a Claude Enterprise (claude.ai) organization. We want one dashboard for both, built on the Admin API.

**One client, two keys.** All Admin API endpoints sit under `https://api.anthropic.com/v1/organizations/`, so a single HTTP client will do. The two organization types authenticate with different Admin API keys, though, and each can call only its own subset of endpoints. The dashboard stores two keys and picks one per panel. For user management calls on the Enterprise side, the key must be an Enterprise Admin API key whose scope fits the request. Our cURL prototype sends it in `x-api-key`, accompanied by `anthropic-version` (the variable holds the API version we target):

```bash
curl "https://api.anthropic.com/v1/organizations/users" \
  -H "x-api-key: $ENTERPRISE_ADMIN_KEY" \
  -H "anthropic-version: $ANTHROPIC_VERSION"
```

**Panels.**

| Panel | Console | Enterprise |
| --- | --- | --- |
| Usage and cost | Usage and Cost Analytics API | Usage and Cost Analytics API and Claude Enterprise Analytics API |
| Workspaces, API keys, rate limits | Yes | No |
| IP allowlist | Beta | Beta |

**Decisions.**

- Usage and cost starts on the Usage and Cost Analytics API, since both organizations can report through it. The Claude Enterprise Analytics API is a second option for the Enterprise organization.
- The workspace, API key and rate limit panels are hidden in the Enterprise view, where those endpoints are unavailable.
- The IP allowlist panel appears in both views with a beta label.